**Are there real Claude Code mods whose code I can read?**

*I learn best from working code. Is there anything beyond toy examples before I write my first mod?*

Yes. Some of the mods built into Claude Code are public in the `mods` directory of the Claude Code repository: https://github.com/anthropics/claude-code/tree/main/mods. A mod is a plugin made of JavaScript or TypeScript event handlers, called hooks, and each published one is a complete plugin with its hooks module and tests. You can read these:

* `diff`: the `/diff` pane
* `agents-md`: loads `AGENTS.md` as project instructions
* `sec-default`: a model for a mod that enforces policy
* `telemetry`: a model for adding a namespace to the mods API

Only some built-in mods are published there, so don't expect to find every one listed in `/plugin`.